JAKALA is a data and AI company with its headquarters in Milan. It has more than 3,600 people spread across 30+ countries, and its clients work in banking, insurance, luxury hospitality, telco, cruise, and education. Anthropic's customer case study on JAKALA lists the company's industry as professional services, its size as large, its location as EMEA, and the featured product as the Claude Agent SDK, on which JAKALA builds its production agents.